**Q: I'm new to all this and keep seeing "pre-built skills" in the Box story. What do they actually contribute?**

Anthropic's Box case study describes them as packaged expertise. Anthropic provides pre-built skills for four formats: PowerPoint, Excel, Word and PDF. According to the case study, they encode what makes a slide visually appealing, how to structure analytical spreadsheets and how to handle complex Word edits cleanly. Box reaches these skills through Anthropic's Skills API and relies on them for the generation step in the Box Agent, its AI agent, so that Box didn't have to develop that format know-how itself.